**Q: Can subagents in the Claude orchestration mode example see my chat history, or spawn subagents of their own?**

Neither. In this Python example for the Claude API, `run_subagent(model, prompt)` begins a new conversation for each subtask. The subtask prompt, sent as a user turn, is the only starting message:

```python
messages = [{"role": "user", "content": prompt}]
```

Each request uses a dedicated system prompt (`system=subagent_system`) and exactly two tools, `tools=[BASH_TOOL, REPORT_TOOL]`. The first runs shell commands, and the second is `report_findings`, which the subagent calls to deliver its results.

The `Workflow` tool, which the main loop uses to fan out, is absent from that list, so a subagent has no tool for starting another fan-out. Any context a subagent needs from the main conversation has to be written into its subtask prompt.